**Can I lower `top_p` or `top_k` on Claude Sonnet 5.5? A teammate said only `temperature` is off limits.**

Your teammate has one third of the list. Claude Sonnet 5.5 (`claude-sonnet-5-5`) rejects all three parameters: setting `temperature`, `top_p` or `top_k` in a request returns a 400 error. The model doesn't quietly ignore the field, so swapping one of them for another just produces the same failure. Leave all three out of the request. If your calls go through a shared helper or a config file that adds any of these fields by default, check there too, and strip them for requests that target Claude Sonnet 5.5.